The Go and C# SDKs are the two Tier-1 SDKs that the Model Context Protocol (MCP) Interceptors Working Group named for reference implementations of interceptors. Its charter, dated 2026-04-21, makes reference implementations in at least two Tier-1 SDKs a success criterion. Interceptors are a proposed MCP primitive with two types: validators return pass/fail decisions, and mutators transform context payloads. The charter listed both the Go SDK implementation and the C# SDK implementation as In Progress, not as finished.